**Q: Which irreversible effects is Claude supposed to warn about before a Common Room contact action runs?**

The contact-actions skill in the Common Room plugin requires the approval request to state what can't be undone for the chosen destination. Its list is:

- A sequence, cadence or flow sends real outreach now and on its schedule.
- A HubSpot workflow runs its own automation and can send emails on its own.
- A Salesloft AI email task queues an email for the rep to review and send.
- A CRM export overwrites fields on existing records.
- Edited messages from RoomieAI, which writes Common Room's AI messages, stay on the contact for later enrollments.
- RoomieAI writes any message without a saved edit at send time.